**Q: Two quick Compliance API questions from a Claude Enterprise admin: are chats from the unified Claude experience reachable, and can I get Claude Docs out in a format Word opens?**

Both became possible on October 8, 2026, and both were released in beta.

For chats, the Compliance API's chat endpoints began returning chats from the unified Claude experience in addition to what they already returned. This applies to Claude Enterprise organizations and works with your existing Compliance Access Key, so no new key is needed.

For documents, the Compliance API gained the ability to download Claude Docs documents as Word files.